**Reviewing an agent loop that handles thinking blocks**

Several mistakes can break a Claude API agent with thinking. Code may assume that reasoning is always present in a response. It may reconstruct the assistant message from selected pieces before returning it. Or it may go back and alter an entry in `messages`. Each has a matching fix: branch on `block.type`, append `response.content` in full as the assistant message, and extend the history without changing it. Together these are the three habits such agents require: read blocks by type, return responses whole, and only add to the history.